`canceled.ProcessingStatus` prints as `"canceling"` right after a successful cancel call in the Claude Go SDK. Here `canceled` is the first value returned by `client.Messages.Batches.Cancel`, which stops a Message Batch (Messages API requests being processed asynchronously). The usual order is to make the call, check `err`, and then read the status.

```go
canceled, err := client.Messages.Batches.Cancel(ctx, batch.ID, anthropic.MessageBatchCancelParams{})
if err != nil {
    log.Fatal(err)
}
fmt.Println(canceled.ProcessingStatus) // "canceling"
```